**Q: Found unclear wording in the MCP spec and want to add an example. Do I need a formal proposal?**

An ordinary pull request is enough. The Model Context Protocol (MCP) project does not use a Specification Enhancement Proposal (SEP), its formal design document, for bug fixes, clarifications, editorial changes, new examples for existing features, tests, or schema fixes that leave behavior unchanged. Your rewording and your example both fall in that group, provided the example illustrates a feature that already exists. One other kind of change sits outside the SEP process: amendments to the governance document itself follow the amendment procedure. When you can't tell whether your change needs a SEP, ask in the MCP Discord before you start.